# Worked example: which limit stops a Linked billing request?

A company runs an OAuth app with Linked billing, the beta Claude Platform OAuth feature that lets a customer's Claude organization pay for Claude API requests from the app. Acme has linked its organization and set a monthly spend cap for the app. The company marks Acme's requests with `bill_to` set to `user_profile`.

**Case 1: the company hits a workspace spend limit that it set itself.** This limit doesn't stop Acme-billed requests. Limits that an app owner sets on its organization or workspaces don't cover usage billed to a customer.

**Case 2: Acme reaches its cap for the app, or Acme's organization reaches its monthly spend limit.** Both controls apply, so the API refuses the requests billed to Acme.

**Case 3: Acme's account can't pay.** Acme is the billed party, so its account is the one that matters. Credit that it bought in the Claude Console qualifies, and with invoiced billing Acme would receive an invoice. If nothing can pay, the API can answer with a 402 (see `linked_organization_spend_limit_reached`). From the response alone, the company can't tell this case from a spend limit.

**Case 4: the company's own usage reaches its usage tier's monthly spend cap.** All of the company's requests are now refused with `enforced_spend_limit_reached`, even those that Acme would pay for. Acme's billed usage never counted toward that cap.

**Case 5: the roles reverse.** The company links its organization to a vendor's app, which bills it. The credit rules now apply to the company's own account: its Console-purchased credit can pay, or it is invoiced if it has invoiced billing.